**Possibly a silly question, but the agent said it saved `fibonacci.txt` and I can't find it in my project folder. Where did it go?**

It was written inside the sandbox. Claude Managed Agents (beta) executes file writes, bash commands and other tool calls there. The session's environment decides where the sandbox lives: an Anthropic-managed cloud sandbox, or a self-hosted one on your own infrastructure. What reaches your application while the agent works is a stream of real-time events, such as `agent.message` for text and `agent.tool_use` for tool calls.

Web search and web fetch are the exceptions, because they run outside the sandbox. Under `limited` networking the environment's `allowed_hosts` list still applies to them, and with no hosts listed they return no pages or search results.